# How to Send and Receive a Screen Share in the Zoom Video SDK for Windows

Sending a share and viewing someone else's share start from different objects, according to the Video SDK skill in the partner-built Zoom plugin (`anthropics/knowledge-work-plugins`).

**Sending.** Call `getShareHelper()` on the root `IZoomVideoSDK` object to get `IZoomVideoSDKShareHelper`, then pick a start method:

- `startShareScreen(monitorId)` takes a monitor ID.
- `startShareView(hwnd)` takes a window handle.
- `startShareComputerAudio()` shares computer audio.
- `startSharingExternalSource(source)` shares from an external source.

`stopShare()` ends the share. The helper also has `isOtherSharing()`, `isSharingOut()`, `lockShare(lock)`, `isShareLocked()`, `enableMultiShare(enable)` and `getWhiteboardHelper()`, which returns `IZoomVideoSDKWhiteboardHelper*`.

**Receiving.** The plugin's guide flags this step as critical. Subscribe through the `IZoomVideoSDKShareAction*` that arrives in the `IZoomVideoSDKDelegate` callback `onUserShareStatusChanged(pShareHelper, pUser, pShareAction)`. Do not use `user->GetShareCanvas()`. Check that the share has started, then attach its canvas to your window:

```cpp
void onUserShareStatusChanged(..., IZoomVideoSDKShareAction* action) {
    if (action->getShareStatus() == ZoomVideoSDKShareStatus_Start) {
        action->getShareCanvas()->subscribeWithView(hwnd, aspect);
    }
}
```

**Inspecting the share.** The share action has more than a canvas. `getSharePipe()` gives a raw data pipe with `subscribe(resolution, delegate)`. `getShareType()` and `getShareSourceId()` describe the share, and `getShareSourceContentSize()` returns a `ZoomVideoSDKViewSize`. `isAnnotationPrivilegeEnabled()` checks the annotation privilege. `getRemoteControlHelper()` is listed for Windows and Mac.